Sending a support case to the best handler, whether an AI agent or a person with specific expertise, can be automated once a platform has analyzed which skills each type of issue demands. One company doing this was, when Anthropic published its case study, building features for deploying the right resource at the right time, with Claude 3 Haiku assigned to high-speed operations and Claude 3.5 Sonnet to complex reasoning. That company is Assembled, a support operations platform.